**A Prompt Sequence for Debugging with Claude, Stage by Stage**

Anthropic's article "Fix software bugs faster with Claude" (October 28, 2025) supplies sample prompts for successive stages of a bug's life, across Claude.ai, its free web interface, and Claude Code, its command line tool for agentic coding.

**Before opening the code.** Ask which scenarios trigger a given error, such as timeouts, rate limiting or missing fields. The sample prompt is "What could cause pagination to silently drop results in this API call?" Anthropic, which names Claude Sonnet 4.5 as the model on Claude.ai, says the answer covers common culprits like cursor mishandling, connection limits and race conditions.

**When the design is in question.** Some bugs yield to structured reasoning rather than direct debugging. Suggested prompts include "Think through concurrency issues if two users trigger checkout simultaneously" and "What breaks if we shorten token expiry from 24 hours to 15 minutes?" The article describes a systematic breakdown of the problem, with race conditions identified and mitigation strategies suggested.

**At the fix.** Claude Code proposes targeted changes consistent with the project's coding style, conventions and architectural decisions. It requests permission before modifying files by default, and Anthropic describes every edit as local, permissioned and reversible. The follow-up prompt is "Explain the changes you just made."

**At validation.** "Write a test that reproduces this bug" and "Run the test suite and show me what changed" direct Claude Code to generate and run tests, which verify that the bug is resolved and that surrounding behavior remains stable.

**At release.** After the tests pass, "Commit these changes and open a PR" has Claude Code produce descriptive commit messages and pull request descriptions, with changes and tests linked.